Every handler in Mei's hiking-app weather server opens with a block of `if` statements that refuse a latitude of 200 or a longitude of -500. She keeps copying these checks around, and callers learn the limits only by tripping over them.

In a Model Context Protocol (MCP) server written with the TypeScript SDK, those limits belong in the tool's `inputSchema`, the description of the arguments that a tool accepts:

```typescript
inputSchema: z.object({
  latitude: z.number().min(-90).max(90).describe("Latitude of the location"),
  longitude: z.number().min(-180).max(180).describe("Longitude of the location"),
}),
```

Constraints such as `.min(-90)` and `.max(180)` do two jobs. They become part of the schema that clients see, so the allowed ranges are published up front. The SDK also rejects any call that breaks them before the tool's code runs. Mei's handler never receives a latitude of 200, and her hand-written range checks can go.